Listeners in Anthropic's Email Agent Demo are TypeScript files that run when an event occurs, and each is tied to one of six event types. `email_received` fires when a new email arrives and is the most common. `email_sent` fires when the user sends an email, `email_starred` when an email is starred, `email_archived` when one is archived, and `email_labeled` when a label is added. The sixth, `scheduled_time`, is time-based (cron) and requires scheduler setup.